The `base` module in `mcp.server.fastmcp.prompts` provides the message types used when defining prompts in a Python FastMCP server for MCP (Model Context Protocol). Types such as `base.Message` and `base.UserMessage` come from it, so a server that defines prompts has to import it. The import sits next to the one for `FastMCP` itself:

```python
from mcp.server.fastmcp import FastMCP
from mcp.server.fastmcp.prompts import base
```